**The WebFetch message `No data for 30s`**

When Claude Code's WebFetch tool fails with a message like `No data for 30s`, it has waited its allowed period of silence without any data arriving. That period defaults to `30000` milliseconds on Claude Code v2.1.336 or later. The environment variable behind it is `CLAUDE_CODE_WEBFETCH_SILENCE_MS`, which requires v2.1.333 or later.

To turn the silence limit off, set it to zero:

```bash
export CLAUDE_CODE_WEBFETCH_SILENCE_MS="0"
```

Even then, 60 seconds without data can still end the fetch with a timeout. The same holds when the variable is set higher than `60000`.